Six functions were enough to cover the hands-on project at one Code w/ Claude 2026 session: an agent for investigating incidents, running on the Managed Agents platform from Anthropic. Those functions took in the definition of three things (the Agent, the Environment and the Session), along with event streaming and the connection of custom tools. Attendees who set out to build and ship this incident investigator did so in the workshop called "Ship your first Managed Agent."